**I've sat through training where I left with nothing but notes. Does the Claude Academy course for scientists leave me with anything I can keep using afterward?**

Yes. In AI Fluency for Scientists (beta), you build three things. One is a workspace where Claude already knows your research, which means you stop explaining it. Another is an agent that finds the new papers in your field and reports to you every week. The last is a benchmark made of five tasks, which shows whether a new model is better at your work. The course is written for life scientists in bench, computational or clinical roles and assumes no AI experience.